The **Events** tab tells a pet-grooming scheduler's developer why his CloudFormation stack failed: the S3 bucket name he picked is already taken. His first idea is to swap the name in the command and redeploy.

For Enterprise Frontier Safeguards (EFS, in beta) customer-owned storage on Claude Platform, a new name calls for a fresh start on both sides, in AWS and in the Claude Console:

1. Delete the failed CloudFormation stack.
2. Delete the storage destination, the bucket's entry under **Storage destinations** in the Claude Console.
3. Connect a new storage destination through **Connect storage**, entering another bucket name.

He then deploys with the command that the dialog shows for the new destination, unedited. The command has to be run exactly as displayed so that the external ID and role names come out right.